A marketing agency has a rule that Claude runs only in approved Slack channels. Its developer has exported all the workspaces, channels and access attachments she could list, and wonders whether the review is finished.

Two steps remain in a full audit with the Claude Tag API (beta, Claude Enterprise organizations only). The first is to check claude.ai for access and channels that the lists leave out. Lists hold only channels that are set up. Targets, the attachments of Bundles (named sets of access), show only channels and workspaces, so a Bundle attached to the organization-wide Slack defaults doesn't appear among them.

The second is to flag the settings and access that the agency's policy forbids. She can flag any channel missing from the approved list where Claude is on, reading `enabled` from its `settings`. A `guest_policy` of `allow` is another example of something to flag when policy forbids it.